**We're a .NET shop and would rather not add another language just for Managed Agents. Which parts of the C# client cover agents, sessions and environments?**

You can stay in .NET, because the official Anthropic C# SDK supports Managed Agents. The feature is in beta, so its entry points sit under `client.Beta` on an `AnthropicClient`:

- `client.Beta.Agents` for agents
- `client.Beta.Sessions` for sessions
- `client.Beta.Environments` for environments

Those three are not the whole surface, since related namespaces are part of the SDK's Managed Agents support too. Plan with the beta status in mind, and start from `client.Beta` rather than `client.Messages` when you write Managed Agents code.